**Q: Odd one: my local settings were being picked up fine in the Python Agent SDK, then I added `skills="all"` and they stopped applying. What did I break?**

Setting `skills` changed what the unset `setting_sources` means. In `ClaudeAgentOptions`, `setting_sources` controls which filesystem settings load, and leaving it at `None` normally loads all sources. Once `skills` is set and `setting_sources` isn't, only the user and project sources load, so local settings drop out.

```python
from claude_agent_sdk import ClaudeAgentOptions

# Only user and project settings load here
options = ClaudeAgentOptions(skills="all")
```

To keep local settings alongside skills, set `setting_sources` explicitly and include the local source in that list.